**Cache write charges after a successful fallback retry**

Seeing a cache write billed on a retry that succeeded has two explanations under Claude's fallback credit beta (`fallback-credit-2026-07-01`). The token from the refusal may have been redeemed, in which case the credit stops at what the first model had read from its cache; the status is then `redeemed`. Alternatively a check failed, the status is `not_applied`, and `reason` says which check; fixing the retry inside the 5-minute window often still earns the credit. The field that separates the two cases is `usage.fallback_credit.status`.